A retired music teacher is planning four nights in a city he has never seen. He cares about staying in a particular part of town, wants a place with a calm feel, needs certain facilities, and dislikes choosing a room without seeing pictures or knowing what it costs right now.

DirectBooker, a plugin that can be added to Claude from the Claude marketplace, addresses those wishes. According to its listing, the plugin helps travelers discover, compare and book hotels at their destination. It describes finding accommodation "in the right neighborhood, with the right vibe, and the amenities you need," which matches his three criteria of location, atmosphere and facilities. The listing also says travelers can see photos, real-time rates and availability for every property. For the teacher, that means candidates can be compared on appearance, current price and open dates before he picks one.